**Q: If my lesson from the `k12-lesson-plan-creation` skill has student sheets and an observation sheet on the same canvas, I should be able to export just one of them cleanly, yes?**

Yes. The skill's `rendering/claude-artifact.md` in anthropics/k12-teacher-skills gives each document its own canvas page with a plain name such as "Lesson plan", "Student materials" or "Observation template". All of a document's artboards (its individual printed pages) stay on that canvas page, so exporting one page's artboards gives exactly that document. Claude writes the canvas settings first: the full list of artboards in order, the canvas pages, and the page the canvas opens on, which is the first document's. After that it writes the artboards, one batch per document, each on its own document's canvas page.